Imagine a support assistant built on the Claude API that fails in production in a way no test case covers. The maintenance response is to turn that failure mode into a new eval case. Meanwhile, older items may have saturated and stopped separating one prompt or model from another; those get hardened instead of left as they are. Adding cases from production failures and hardening saturated items are two parts of keeping the eval as a living suite.